**Prompts and `!` commands entered while backgrounding (Claude Code v2.1.296)**

A prompt or `!` shell command entered just as a session moves to the background got defined handling in Claude Code v2.1.296: it was stopped or left unsent, and its text was kept in prompt history. Earlier releases had three problems. The response or command kept running where you could no longer see it. A prompt sent right after `←` could run a second time unseen. A prompt typed while `SessionStart` hooks were still running was lost, neither sent nor saved in prompt history. Backgrounded sessions appear in agent view, a research-preview feature.